**Our analyst only saw the case on day three**

*A Safety Case sat unnoticed in our queue for three days. Does the response window start when someone opens it?*

No. The window is 7 calendar days measured from the Safety Case's `created_at` timestamp, so those three days are already spent and about four remain. A Safety Case is what Anthropic sends your organization for review, listing flagged messages. Investigate it first, then send one request through the Safety Cases API (beta, part of the Compliance API) before the window ends. Don't rush out a placeholder to stop the clock. The response closes the Safety Case, and you can't change it later, so what you send has to be your team's final finding.